**I'm an Owner in our Claude Enterprise organization, not an engineer. I was sent a tunnel URL for an MCP server and asked to "add it". Where do I click?**

You're creating a custom connector for a server behind your MCP tunnel. In claude.ai:

1. Open **Organization settings > Connectors** and click **Add** or **Add connector**.
2. Pick the custom connector option, and choose **Web** if the dialog asks for a type.
3. Enter the connector URL, check or fill in the name, and choose the authentication settings that your engineer specified.
4. Keep **Tunnel OAuth configuration** switched off, then click **Add**.

These are the standard steps. An OAuth authorization server that is internal or blocks Anthropic by source IP can require a different procedure, so confirm that case with the engineer first.